`/git-status` is an example Claude Code slash command from the plugin-dev plugin's command-development skill in anthropics/claude-plugins-official. With `allowed-tools: Bash(git:*)`, it collects repository state through four inline bash calls, each written as an exclamation mark before a backticked command. It then tells Claude to provide a summary of changes, suggested next actions, and any warnings or issues.

```markdown
**Current Branch:** !`git branch --show-current`

**Status:** !`git status --short`

**Recent Commits:** !`git log --oneline -5`

**Remote Status:** !`git fetch && git status -sb`
```